A craft brewery's fermentation dashboard should show "preparing", "running" and "done" while Claude analyzes gravity readings. Its developer fakes those stages with timers.

Streaming the Claude API's code execution tool with `"stream": true` supplies the real sequence for a Bash call:

```sse
event: content_block_start
data: {"type": "content_block_start", "index": 1, "content_block": {"type": "server_tool_use", "id": "srvtoolu_xyz789", "name": "bash_code_execution"}}

event: content_block_delta
data: {"type": "content_block_delta", "index": 1, "delta": {"type": "input_json_delta", "partial_json": "{\"command\": \"python analyze.py\"}"}}

// Pause while the command runs

event: content_block_start
data: {"type": "content_block_start", "index": 2, "content_block": {"type": "bash_code_execution_tool_result", "tool_use_id": "srvtoolu_xyz789", "content": {"type": "bash_code_execution_result", "stdout": "   A  B  C\n0  1  2  3\n1  4  5  6", "stderr": "", "return_code": 0, "content": []}}}
```

The `server_tool_use` block opens the call, and the deltas carry the command, which together suit "preparing". The pause corresponds to "running". The block at the next index means "done": its `tool_use_id` matches the call's ID, and it holds `stdout`, `stderr`, `return_code` (0 for success) and `content`.